In Anthropic's Python SDK, `response.headers.get("anthropic-workspace-id")` returns the ID of the workspace that a Claude Messages API request's credential resolved to. The `response` object comes from `client.messages.with_raw_response.create`. Before running this example, set `ANTHROPIC_API_KEY` to a key scoped to a single workspace; an Admin API key is the wrong credential here.

```python
import anthropic

client = anthropic.Anthropic()

response = client.messages.with_raw_response.create(
    model="claude-opus-5-6",
    max_tokens=1024,
    messages=[{"role": "user", "content": "Hello, Claude"}],
)
workspace_id = response.headers.get("anthropic-workspace-id")
print(f"Workspace ID: {workspace_id}")
```